**One request is not enough to finish a browsing task**

A single Messages API call does not complete a task such as reading a documentation site, because the first reply only asks for browser operations. Your code has to carry them out in a browser it runs, report what happened, and call the API again, as many times as needed, stopping once Claude answers the user in text. This back-and-forth is the agent loop of the browser use tool, declared as `browser_toolset_20260801`. The requested operations are called member tool calls, and the code that runs them is your executor.